A developer at a property management firm wants an agent to summarize the minutes of a tenants' meeting. She has been pasting the minutes into the same string as her question, so the two run together. The beta Create Session request for Claude Managed Agents on Amazon Bedrock (`POST /anthropic/v1/sessions`) lets her send them as a separate `document` block inside a `user.message` in `initial_events`, the events sent at creation. For plain text, the source has `type` set to `"text"`, `media_type` set to `"text/plain"` (the only accepted value) and a `data` string that cannot be empty. The block also takes an optional `title` and an optional `context` string, which gives the model extra background on the document.

```json
"initial_events": [{
  "type": "user.message",
  "content": [
    {"type": "text", "text": "Summarize the decisions."},
    {
      "type": "document",
      "source": {
        "type": "text",
        "media_type": "text/plain",
        "data": "Item 1: roof repair approved."
      },
      "title": "Tenants' meeting minutes",
      "context": "Typed by the building manager."
    }
  ]
}]
```